**Round trip with an undocumented field: send one, read one back**

*Short example wanted. Ruby, Claude API, a body parameter and a response property that the SDK doesn't document.*

Put the parameter in `extra_body` under `request_options:`, then index the response with a symbol:

```ruby
anthropic = Anthropic::Client.new
value = "example"
message = anthropic.messages.create(
  max_tokens: 1024,
  messages: [{role: "user", content: "Hello, Claude"}],
  model: :"claude-opus-5-6",
  request_options: {extra_body: {my_body_parameter: value}}
)

puts(message[:my_undocumented_property])
```

Both names are placeholders for your own. The Anthropic Ruby SDK lets you send undocumented parameters to any endpoint, not only `messages.create`, and the bracket syntax reads response properties that the SDK doesn't document. Pass only trusted data this way, because `extra_` values override documented parameters of the same name.